**Receiving a skill from a colleague**

Nothing activates by itself when a coworker sends you a skill or plugin in a Claude Team or Enterprise organization. The item waits, switched off, for you to turn it on, and after that you can put it to use. Changing what is inside it is not possible for a recipient, since items shared between users are view-only.